**Calling Claude from the terminal**

*Can I try a Claude prompt from my shell without writing a script? Multi-turn too?*

Yes. The `ant` CLI sends Claude Messages API requests with `ant messages create`. A single-turn request to Claude Opus 5.6 uses flags:

```bash
ant messages create \
  --model claude-opus-5-6 \
  --max-tokens 1024 \
  --message '{"role": "user", "content": "Hello, Claude"}'
```

For several turns, repeat `--message` once per message. The same command also takes the request as YAML in a heredoc, with the keys `model`, `max_tokens` and `messages`:

```bash
ant messages create <<'YAML'
model: claude-opus-5-6
max_tokens: 1024
messages:
  - role: user
    content: Hello, Claude
  - role: assistant
    content: Hello!
  - role: user
    content: Can you describe LLMs to me?
YAML
```

The flag is spelled `--max-tokens`, while the YAML key is `max_tokens`.